Citations, the Anthropic feature that lets Claude reference the exact passages of user-provided documents, does not require file storage. It also integrates with the Messages API. In its announcement of June 23, 2025, Anthropic pointed to these two properties as the reasons the approach offers what it called "superior flexibility and ease of use."